At a 3D printing shop, an agent asks for a price estimate, a material check and a slow mesh repair all at once. The developer's client handles them one after another, so the quick requests wait behind the repair.

In Claude Managed Agents, the reference Python loop for custom tools (functions that your own code runs) avoids this queue with asyncio. It uses the async client's beta sessions interface and gives each approval prompt and each tool run a separate task, so calls are answered side by side.

```python
import asyncio
from anthropic import AsyncAnthropic

sessions = AsyncAnthropic(max_retries=10).beta.sessions

async with asyncio.TaskGroup() as group:
    tasks[step, call_id] = group.create_task(step(call))
```

Here `step` is the coroutine that prompts the user or runs the tool, and both your tool function and your approval function are `async`. Python 3.11 or later and `anthropic` 2.19.0 or later are required.